Writing a JSON schema was unnecessary for web search in Anthropic's Claude Messages API streaming example. The custom tool `get_weather`, from the streaming tool use example, spelled out a `description` ("Get the current weather in a given location") and an `input_schema` with a required `location` string. The search tool omitted both and was declared in Python as `{"type": "web_search_20250305", "name": "web_search", "max_uses": 5}`. That declaration consists of a `max_uses` value of 5, the name `web_search` and the type `web_search_20250305`.